"We never gave it a login for that site, so it can't post there," argues the developer of a portfolio-review agent for an art school. Student portfolios live on a free website host, and the plan is to allow the whole domain with a wildcard.

The login could come from someone else. In a Claude Managed Agents (beta) cloud environment, access is granted by host, and the sandbox can use any credential that a command supplies against an allowed host. That includes a credential that someone hid in text the agent reads, such as a portfolio description.

Two rules apply to `allowed_hosts`, the host list of a `limited` environment. List only hosts you operate or trust. Avoid `*.` wildcards and shared-hosting domains where anyone can publish content. The school can attach the portfolios as files, which stay available to the agent regardless of `allowed_hosts`.